Amendment A1 to the run1-toml Translation Rulebook in anthropics/code-migration-kit-with-claude-code, applied post-inventory, added a mapping for the `InlineTableDict` sentinel in toml 0.10.2 (`decoder.py:631`). Its dynamic multiple inheritance at line 644 cannot be expressed in TypeScript, so it became a Symbol brand set on the plain object and checked by `isInlineTable()`:

```ts
const INLINE_TABLE = Symbol('toml.inline_table')
```

A brand was chosen over a class because the value must satisfy both `isTable()` and the dict-to-plain-object mapping. The gap came from an UNKNOWN inventory row (`encoder.py:227`), confirmed by skeptic review.